Claude Cowork skills, the reusable playbooks that teach Claude specific kinds of work, function the same way inside any conversation, including conversations inside a project. A skill built for variance analysis, for example, shows up whenever variance analysis is the task. That holds whether the user is working in the default Cowork session or inside a specific finance project.